**Putting a gateway in front of the model changes which terms you look up**

When model calls from self-hosted Claude Managed Agents go through a model gateway, look at where the gateway forwards them, because that provider's terms are the ones in force. Calls that the server makes to the Claude API follow your organization's arrangement with Anthropic. Apart from the separate retention requirement that certain models have, those calls get the same treatment as any other Messages API call for an organization that holds legacy zero data retention (Legacy ZDR).